**My teammate's Python uses `client.beta.organization.spend_limits` for Claude Enterprise limits. I'm on Java, and others here use Go and TypeScript. What's the equivalent?**

Each SDK exposes the Spend Limits API under its beta organization namespace, spelled to suit the language:

| Language | Accessor |
| --- | --- |
| Java | `client.beta().organization().spendLimits()` |
| Go, C# | `client.Beta.Organization.SpendLimits` |
| TypeScript | `client.beta.organization.spendLimits` |
| Python | `client.beta.organization.spend_limits` |
| PHP | `$client->beta->organization->spendLimits` |
| Rust | `client.beta().organization().spend_limits()` |

From a terminal, the `ant` CLI offers the same endpoints under `ant beta:organization:spend-limits`. Watch the casing: Python and Rust use `spend_limits`, while Java, TypeScript and PHP use `spendLimits`. Whichever you choose, the calls need an Enterprise Admin API key and a Claude Enterprise organization.